About half the single agent's time was already gone before any prompt mentioned the clock, at a price of 3.3 points (95% interval 2.1 to 4.6 lower) on the DRACO deep-research benchmark. Telling the agents that time matters and showing them elapsed seconds brought typical-task cost down 20% and time down 17%, while the score slipped 1.6 points (95% interval 0.3 to 2.8 lower). Anthropic measured these figures on the Claude API for a Claude Opus 5.5 team, a lead agent able to start helpers, though it mostly worked alone.